A small Python worker on AKS drafts replies for a bike-rental help desk. It does not use the Azure Identity library, and its author needs a Microsoft Entra token to exchange for Claude API access through Workload Identity Federation.

With Entra Workload Identity configured, one form-encoded POST to the tenant's token endpoint returns it. The Kubernetes-projected token file serves as the client assertion:

```python
import os
from pathlib import Path
import requests

response = requests.post(
    f"https://login.microsoftonline.com/{os.environ['AZURE_TENANT_ID']}/oauth2/v2.0/token",
    data={
        "client_id": os.environ["AZURE_CLIENT_ID"],
        "grant_type": "client_credentials",
        "scope": "api://<APP_ID>/.default",
        "client_assertion_type": "urn:ietf:params:oauth:client-assertion-type:jwt-bearer",
        "client_assertion": Path(os.environ["AZURE_FEDERATED_TOKEN_FILE"]).read_text(),
    },
    timeout=5,
)
response.raise_for_status()
entra_token = response.json()["access_token"]
```

The webhook injects all three environment variables into a labeled pod. `AZURE_CLIENT_ID` identifies the managed identity, while `<APP_ID>` is the client ID of the app registration representing the Claude API audience. Wrapped in a function, this code becomes the Anthropic Python SDK's `identity_token_provider`.